**Q: My Claude Code settings still have `skipAutoPermissionPrompt` from a while back. Do I need it to hide the auto mode notice, or should I delete it?**

That depends on your version. In Claude Code v2.1.353 and later, `skipAutoPermissionPrompt` has no effect. The key is still accepted, so leaving it in the file is fine.

On v2.1.352 or earlier, it does have a job: set to `true`, it skips the one-time terminal notice that appears after you or your organization turns on auto mode.

```json
{
  "skipAutoPermissionPrompt": true
}
```

The key is a Boolean, unset by default, and belongs in user settings (`~/.claude/settings.json`) or managed settings. A repository can't set it on your behalf.